**Q: Format of `previous_value` / `current_value` in `org_data_residency_updated`? I expected JSON arrays of geos.**

They are strings, and the format depends on the `type` of each entry in the activity's `updates` array. For `allowed_inference_geos`, the value is either a comma-separated list of geo codes, such as 'global,us', or the literal 'unrestricted'. For `default_inference_geo`, it is a single geo code. An `updates` entry from the Compliance API feed (GET `/v1/compliance/activities`) can look like this:

```json
{
  "type": "allowed_inference_geos",
  "previous_value": "unrestricted",
  "current_value": "global,us"
}
```

Test for 'unrestricted' before you split on commas, or you will treat that word as a geo code. Both fields are optional and may be null.